"What's new in Claude Code" is a session of Code w/ Claude 2026, listed on claude.com. Its description bills it as a twenty-minute summary of what's new in Claude Code. The session is described as covering three things: what shipped, why Anthropic built it, and how to get started.